The message `Preprocessor directive expected`, error code CS1024, points at .NET file-based-app syntax in a Claude API program that uses the Anthropic C# SDK. Two kinds of line cause it when `Program.cs` is compiled through an existing `.csproj`:

```text
#!/usr/bin/env dotnet
#:package Anthropic@*
```

The first is a shebang and the second is a package directive. Removing them resolves the error. What remains should be a plain body made of `using` statements followed by top-level statements:

```csharp
using System;
using Anthropic;
using Anthropic.Models.Messages;

AnthropicClient client = new();
```